**Our infra team picked Claude Platform on AWS. Do I have to redesign my agent's file inputs?**

*My design has a plain chat path and an agent path, and both read previously uploaded files. I've been told cloud offerings usually only get the basic request API.*

That assumption doesn't hold here. Claude Platform on AWS supports the Files API through two APIs: the Messages API and Managed Agents. Each has the status Available, and each covers all models.

Your chat path can put a `file_id` in a `document`, `image` or `container_upload` block of a Messages request. Your agent path can mount uploads in the Managed Agents session sandbox, where they appear read-only under `/mnt/session/uploads`. Files the agent writes to `/mnt/session/outputs/` can be downloaded with the Files API.